`/clear` in the Claude Code CLI starts fresh with an empty context window. The conversation you were having is not discarded: Claude Code saves it as the previous session. You can get back to it with `/resume`, the command that switches to a different session. While you are still in the same Claude Code process, the rewind menu's previous-session entry also leads back to it.